A game developer wants his studio's plugin to reach their code host. He has found the config file but isn't sure what an entry should look like or where the address comes from.

According to the cowork-plugin-customizer skill in Anthropic's anthropics/knowledge-work-plugins repository, a plugin's MCP config file, which lists its MCP servers (connectors), supports both wrapped and unwrapped formats. The skill's example is the wrapped one, with servers nested under `mcpServers`:

```json
{
  "mcpServers": {
    "github": {
      "type": "http",
      "url": "https://api.githubcopilot.com/mcp/"
    }
  }
}
```

The entry is keyed by the server name `github` and has a `type` and a `url`. For the address, the skill says to use the `url` field from the results of `search_mcp_registry`, the tool that searches the MCP directory.